# Review comments on a team's Claude Code onboarding draft

**Draft:** "Claude Code is a chat window that suggests text for you to paste."

**Comment:** This describes Claude without tools, when it can only respond with text. Claude Code provides tools, and those make it agentic: Claude can edit files, read code, run commands, search the web and interact with external services. The result of each tool use flows back and shapes the next decision.

**Draft:** "It has tools for files and the shell."

**Comment:** Incomplete. The built-in tools generally fall into five categories:

- **File operations:** read, edit, create, rename, reorganize
- **Search:** file patterns, regex over content, codebase exploration
- **Execution:** shell commands, servers, tests, git
- **Web:** web search, documentation fetching, error message lookup
- **Code intelligence:** type errors and warnings after edits, definitions, references

Add that tools also exist for spawning subagents, asking the user questions and other orchestration.

**Draft:** "Jump to definition works out of the box."

**Comment:** Wrong. Code intelligence requires code intelligence plugins.

**Draft:** "Open the file you want fixed, since it only sees that one."

**Comment:** That limit belongs to inline assistants that see only the current file. Claude Code works across the whole project. For "fix the authentication bug," it finds and reads multiple files, edits them in a coordinated way, tests the fix, and commits if asked.

**Draft:** "Every request gathers context, acts, then verifies once."

**Comment:** The agentic loop varies with the request. A codebase question may stop at gathering context, a bug fix cycles repeatedly through all three phases, and a refactor may involve extensive verification. Each step follows from what the prior one revealed, sometimes across dozens of actions with course corrections along the way.